No prompting setup guarantees a message after every tool call from Claude Fable 5.2. Gaps of several calls remain even with the setup suggested for more interactive updates, which pairs the harness's silence reminder with system prompt text requesting an opening line and a closing recap. The model works well on long-running asynchronous tasks, and Anthropic therefore recommends Claude Fable 5.2 for jobs where frequent updates are not needed by anyone.